A marine weather app's platform engineer keeps receiving small requests about Claude's setup in the forecasters' Slack channel: add the new buoy data repository, block an outdated site, reword a line of guidance. She wants to know which of these a script can handle.

The setup is a Claude Tag Bundle, a named set of access attached to a Slack channel or workspace. Through the Claude Tag API, the parts of a Bundle that can be changed include:

- the instructions for Claude
- GitHub repositories
- the plugins that the Bundle loads
- credentials for outside services
- allowed and blocked domains

Her three requests fall under repositories, domains and instructions. Making the changes takes an Enterprise Admin API key with the `write:claude_tag` scope. The Claude Tag API is a beta feature that only Claude Enterprise organizations can use.